`managed-agents-2026-04-01` is the beta header for Claude Managed Agents, and sessions with async tools, a beta feature, use it. In such a session, the client has several moves available while the agent's scripts and tool calls are still open. It can send the agent a message, ask for a report, end work early, or reconnect to the session. A user who checks on a deploy after 10 minutes and then cancels it calls for two of those moves: a report and an early end.